**`ambience` and `cues` in a theme's `sound` object**

`ambience` and `cues` are the two parts of the `sound` object that a Claude Code mod passes to `$.theme.set` for the Claude Desktop app's Code tab (Claude Code v2.1.329 or later). `ambience` holds the background sound, and `cues` holds sounds for events, keyed by event name. Each sound has a `layers` list. In JavaScript:

```javascript
const sound = {
  ambience: {
    layers: [{ wave: 'brown', drone: true, gain: 0.2 }],
  },
  cues: {
    done: {
      layers: [{ wave: 'bell', notes: ['C5', 'E5', 'G5'], step: 0.15, gain: 0.3 }],
    },
  },
}
```

This plays soft background noise and three bell notes when Claude finishes a turn.